**Claude Tag acting in other channels**

A Claude Tag session works in the Slack conversation where you asked, and it can also reach other public channels that Claude is a member of. Asking in `#team-eng` to "post a summary of this thread in #announcements" produces a new top-level message in `#announcements`. Where you ask sets the limits:

- Public channel: Claude can post, reply, or react in the other channel.
- Private channel or group DM: it cannot do any of these.
- One-to-one DM: new top-level posts only, each after you select **Approve and post**.